Forty lines of scanner output landed in a pull request for a real-estate listing assistant on Claude Sonnet 5.5, each labelled as a confirmed bug. That label is premature. `prefix_diff.py --scan` looks for code that edits already-sent history, which breaks preserved thinking (the Claude API check that a replayed `thinking` block's conversation is unchanged), and it matches by regex. Its output is a set of leads. The developer reads each one and confirms it with the API's response or with the pair diff, which compares consecutive captured requests:

```text
python3 shared/preserved-thinking-migration/prefix_diff.py captures/conversation-0001.jsonl
```

An empty scan would have proved just as little, since an application can express an edit in words that the patterns do not know. The scan is optional. The hand review is mandatory, and it covers prompt assembly, tool declaration, history management, injection, modes, tools listed in the prompt, persistence, thinking handling and sessions.